**Decision guide: when to apply progressive disclosure on the Claude API**

Progressive disclosure is the approach to trimming input-token cost on the Claude API. It sends the model only the material its task calls for and leaves the remainder available to fetch. None of its techniques should be applied by reflex, because each pays off only in certain workloads. Three examples show the pattern.

| What inflates the input | Technique | Leave it alone when |
|---|---|---|
| A large reference document in every prompt | Put it behind a tool or skill for on-demand retrieval | Most calls use most of it, or the eval shows misses on rules the model must now look for |
| Many or heavy tool schemas | Tool search, with `defer_loading` on rarely-used tools | Schemas total less than roughly 10K tokens, where the search step is overhead |
| Large tables or artifacts inlined | Files API plus code execution, so only the answer enters context | There is nothing to extract or compute |

Prompt caching comes earlier in the order and changes the arithmetic. A document that sits in a cached prefix is cheap to resend, so it helps to know whether caching works before deciding to move that document out.

Usage history answers that question when it exists. When it does not, write a cache probe, a scratch script for the project's stack that submits one representative request twice without altering a byte. It signals failure through a non-zero exit if the repeat reports no `cache_read_input_tokens`. Running it costs tokens and can trigger the project's tools, so state-changing tools call for a scratch environment.